**Anthropic Trust Center, Data Processing Addendum and Privacy Center articles**

The Anthropic Trust Center and the Data Processing Addendum together provide Anthropic's certifications, sub-processors, security documentation and contractual data terms. For an organization on Claude Team or Enterprise that is getting an AI use policy signed, two Privacy Center articles are the ones to forward to the signer: "Is my data used for model training?" and "How long do you store my organization's data?".